SEP-991 is a Model Context Protocol (MCP) proposal created 2025-07-07 that adds OAuth Client ID Metadata Documents as a third way to register a client. With this mechanism, the client's identifier is an HTTPS URL pointing to a JSON document of client metadata. It sits beside pre-registration and Dynamic Client Registration (DCR), and both of those remain unchanged. Servers MAY support any combination of the three. SEP-991 has Final status and is kept as a historical record of the accepted design, so the current MCP specification holds the authoritative requirements.